**Letting Claude read a file during a plugin eval**

For Claude to read a file in a `claude plugin eval` run, the case has to grant a tool that can do it, such as `Read`, through `allowed_tools` in the `prompt.md` frontmatter. Referring to the file inside the prompt text doesn't attach it. In Claude Code plugin evals the prompt body arrives verbatim, so a mention in `@path` form stays as plain text.